Keys that never expire can be collected in a few lines of Python against the Claude Admin API. List the API keys with `client.organization.api_keys.list`, then keep each one whose expiry value is `null`, which the code below tests as `None`. Any key that fails the test has an expiration, and the same field says when it falls. The field to check is `expires_at`. Iteration fetches further pages automatically, so `limit=10` does not cut the search short.

```python
client = anthropic.Anthropic()

non_expiring = [
    api_key.id
    for api_key in client.organization.api_keys.list(limit=10)
    if api_key.expires_at is None
]

print(non_expiring)
```